**Claude for M365 with a different Office user on one device**

Claude for M365 keys chat history to a user identity, so a second person who signs in to Office on the same device sees their own conversations and not those of the previous user. There is one exception. Where Office does not supply the Microsoft Entra ID sign-in, both people can resolve to the same identity, and in that case they share a single conversation list.